A warehouse scheduling tool runs on Amazon Bedrock, and its developer wants the model to work harder on route conflicts than on status questions within the same conversation. The open question is which models allow that on Bedrock.

Per-message `effort`, a beta that sets `effort` in a system message's `output_config`, does the job, and Bedrock has two model lists for it. On Claude in Amazon Bedrock it covers Claude Fable 5.1, Claude Mythos 5.1 and Claude Opus 5.5. Through the Bedrock InvokeModel API it covers Claude Opus 5.6, Sonnet 5.6, Fable 5.2, Mythos 5.2, Fable 5.1 and Opus 5.5.

If the scheduler uses Claude Sonnet 5.6, InvokeModel is the listed route. There the beta value belongs in the request body's `anthropic_beta` array, as this JSON fragment shows:

```json
{"anthropic_beta": ["mid-conversation-output-config-2026-07-01"]}
```